A meal-planning app summarizes old chat turns but leaves the newest ones whole, and its developer wants an automated test that Claude's reasoning in those turns survives. On the Claude API this involves compaction (beta) and preserved thinking, where a prefix check compares returned thinking blocks with the conversation that produced them.

The test uses one model that runs the check throughout, such as `claude-fable-5-1`, with the beta headers `compact-2026-09-04` and `thinking-binding-controls-2026-08-01`:

1. Hold a brief conversation with thinking on.
2. Compact the older turns, leaving out at least one turn that contains a thinking block.
3. Send a request ordered as compaction block, kept turn, new `user` message, with `thinking.block_binding.prefix_mismatch_behavior` set to `"error"`.

The `"error"` value makes a failing block produce a 400 stating that the block is bound to a different conversation. A 200 with empty `input_transformations` means nothing failed or was dropped.